Someone who wants a figure out of their data, and wants to ask for it in ordinary words, can use a plugin from the Claude marketplace. The question is put in plain English. What comes back is the number along with its method of calculation and the basis it rests on. The plugin that does this is called Analytics Agent.